**Seeing the company's scan results while coding**

Yuki is a backend developer at an insurer whose security team uses the managed Claude Security product, the Enterprise-plan hosted service that monitors connected repositories. A colleague pastes its findings into chat messages for her, and she retypes them into Claude Code.

The Claude Security plugin for Claude Code has a command that removes this step. In a session with the plugin installed, she enters:

```
/claude-security:hosted
```

The command shows the managed product's findings in her session. It applies only when the organization uses the managed Claude Security product.

Before running it, Yuki should read two things in the plugin's folder, `plugins/claude-security`, of the `anthropics/claude-plugins-official` GitHub repository: the requirements and the risks, each under the heading "Findings from hosted Claude Security". The requirements are in the plugin's readme and the risks in its security policy.